# Portability checklist: one Claude app, several clouds

An application that appends `role: "system"` messages to a Messages API conversation depends on up to two features. Mid-conversation system messages (new instructions) are stable. Mid-conversation tool changes (offering or withdrawing tools between turns) are in beta and need a header. Check three things before deploying to a new platform.

**1. The model.** Both features run on the same set: `claude-haiku-5-5`, `claude-sonnet-5-5`, `claude-sonnet-5-6`, `claude-opus-4-8`, `claude-opus-5`, `claude-opus-5-5`, `claude-opus-5-6`, `claude-fable-5`, `claude-fable-5-1`, `claude-fable-5-2`, `claude-mythos-5`, `claude-mythos-5-1` and `claude-mythos-5-2`. Where a model lacks mid-conversation system messages, move to a supported model or fall back to the top-level `system` field.

**2. The platform and header.**

| Platform | System messages | `inline-tools-2026-09-15` | `mid-conversation-tool-changes-2026-07-01` |
| --- | --- | --- | --- |
| Claude API | Stable | Yes | Yes |
| Claude Platform on AWS | Stable | Yes | Yes |
| Microsoft Foundry | Stable | Yes | Yes |
| Claude Models on Google Cloud (Anthropic managed) | Stable | Yes | Yes |
| Claude Models on Google Cloud (Google managed) | Stable | No | Yes |
| Amazon Bedrock | Stable | No | Yes |

One of the two headers is enough to turn on tool changes. On the four platforms that take both, choose `inline-tools-2026-09-15`. On Amazon Bedrock and Google-managed Claude Models on Google Cloud, `mid-conversation-tool-changes-2026-07-01` is the supported header.

**3. The Bedrock operation.** With Amazon Bedrock's `bedrock-runtime`, mid-conversation system messages are available through InvokeModel only. Code written against Converse cannot use them.